Lena teaches an evening programming class and would like her students to follow, in a notebook, how AI agents can catch a bug, demonstrate it and repair it on a small example.

The claude-cookbooks notebook "Unblocking Code Review with the Claude Agent SDK" covers that ground. It accompanies `pr-review-crew`, the pull request review crew in anthropics/claude-quickstarts, and it finds, proves and fixes on the quickstart's demo pull request. Its path is `claude_agent_sdk/pr_review_crew/pr_review_crew.ipynb`:

```text
https://github.com/anthropics/claude-cookbooks/blob/main/claude_agent_sdk/pr_review_crew/pr_review_crew.ipynb
```

The demo is a small shop, `tinyshop/`, with a pull request that adds a button to quote postage. That change has a bug that none of its own tests catch. In the crew, proving a bug means producing a failing test, so students see evidence for a finding before the fix.